**MCP revision 2026-07-28**

MCP revision 2026-07-28 is the version of the Model Context Protocol that a server must serve in order to give skills to Claude through the Skills extension. The transport is Streamable HTTP, and stdio is an option for Claude Code. Adopting this revision doesn't replace older support: the server keeps answering `initialize` for whichever earlier revisions it already serves.